A fitness coach wants generated images to look unmistakably like her. Her idea is to attach the same selfie twice so the model pays double attention to her face.

The QuickDesign skill, published in the anthropics/claude-plugins-community repository, lists this among its common mistakes for nano-banana-2 and Seedance 2.0 R2V (reference-to-video). Passing the avatar, meaning the photo of the person, as both `@Image1` and `@Image2` doesn't strengthen identity. According to the skill it only confuses the model, and one identity reference is enough.

Those labels come from the order of the `--reference-image` flags, so the coach passes her selfie once, first, as `@Image1`. If she is holding a product in the shot, the next flags go to photos of that product, as in the skill's usual arrangement of avatar first, then product views as `@Image2` and `@Image3`.